**Q: Does Claude log what it did with the origins my MCP App declared for embedding? I didn't see any message about them, so I figure they were approved.**

Don't draw that conclusion. Claude does report on declared origins, but a missing report is no evidence that an origin was allowed.

The report is a line in the developer console on the Claude page. It begins with `[mcp-ext-apps-host]` and names `frameDomains`, the field where your app declares the origins of websites that it loads in an `<iframe>`. In that line, Claude states what it did with those origins. For a custom connector, meaning one that a user added by URL, the wording also helps you tell whether embedded sites are available for custom connectors where the view opened.